A language-learning company runs several services on different Claude models. After one service hit a 400 for requiring a tool call, a developer proposed deleting every tool-control setting across the codebase, assuming the Claude API had removed the capability.

The restriction is narrower than that, because it is specific to certain models. Claude Fable 5 and Claude Opus 5 accept both forcing values of `tool_choice`: `{"type": "any"}`, which requires at least one tool, and `{"type": "tool", "name": ...}`, which requires the named one. The models that reject them are Claude Fable 5.2 and 5.1, Claude Mythos 5.2 and 5.1, Claude Opus 5.6 and 5.5, and Claude Sonnet 5.6 and 5.5.

Even on those eight, `{"type": "auto"}` and `{"type": "none"}` are unaffected. Only requests that send `any` or `tool` to one of the eight need changing.